A regional internet provider puts engineers into a special emergency group in Claude Enterprise whenever the network fails. The group's custom role grants broader access. The developer of the ticket-closing automation notices that the group only ever grows, because nothing takes people out.

Group membership in a Claude Enterprise organization can be removed through the API. These groups are called RBAC groups, and one request removes one member from one group:

```
DELETE /v1/organizations/rbac_groups/{rbac_group_id}/members/{user_id}
```

Fill in the incident-responders group's ID, such as `rbac_group_01UvWxYzAbCdEfGhIjKlMn`, and the member's ID, such as `user_01AbCdEfGh`. Trigger the call when the incident system marks the incident closed, since the membership was meant only for the incident's duration. If the same engineer's spend limit was also raised through the Spend Limits API, roll that change back as well.